**Questions and answers for MCP server developers: "Reduced MCP session initialization overhead"**

*Does someone who runs an MCP server connected to Claude.ai have to do anything about this change?*
Not according to the draft announcement of that title in the anthropics/claude-ai-mcp repository on GitHub. It labels the change an Improvement and states that no action is required, on the grounds that it is a performance improvement.

*What is supposed to be faster?*
Connection times for MCP (Model Context Protocol) servers. The draft explains that "Claude.ai now performs fewer round-trips during MCP session setup, resulting in faster connection times for MCP servers."

*What did Anthropic reduce to get that result?*
The count of initialization handshakes. In the draft's account, Anthropic had lowered how many of these handshakes occur when Claude.ai connects to an MCP server.

*Is the wording final?*
The announcement carries the status "Draft - needs comms review", so it should be read as draft text from Anthropic.

*How can a developer hear about changes of this kind?*
The repository's README suggests a low-noise route for announcements only. Go to Discussions, select the Announcements category, open any message in the list, and click **Subscribe**. Session behavior changes are among the topics that subscribers are notified of, along with protocol changes, new MCP capabilities, breaking changes and deprecations, and security updates.

*Where does a bug with an MCP server or integration get reported?*
The same repository's Issues accept bug reports for MCP servers and integrations, as well as requests for new features or improvements.